**Q: I counted 20 tools on the FreshBooks connector for Claude, with just one about the business profile. Did I get that right?**

Yes on both counts. The FreshBooks connector's listing in the Claude marketplace shows 20 tools in three groups, marked by the prefix before the double underscore: `accounting-reports`, `accounting` and `business-profile`. The only tool in the last group is this one:

```
business-profile__list_businesses
```

The `accounting-reports` group has five tools, such as `accounting-reports__get_trial_balance_report`. The `accounting` group has the remaining fourteen, made up of six "get" tools like `accounting__get_client` and eight list tools like `accounting__list_payments`.